**Q: Only asked for pip packages. Why does the new environment list apt, cargo, gem, go and npm?**

That is the normal shape of the response, and those lists are empty. In the example for the Claude API's beta Create Environment endpoint (`POST /v1/environments`), the request specified only `"pip": ["pandas", "numpy"]`, and the returned `config.packages` listed all six package managers plus `"type": "packages"`:

```json
"packages": {
  "apt": [],
  "cargo": [],
  "gem": [],
  "go": [],
  "npm": [],
  "pip": ["pandas", "numpy"],
  "type": "packages"
}
```

Each manager the request left out appears as an empty array. The keys stand for Ubuntu/Debian (`apt`), Rust (`cargo`), Ruby (`gem`), Go (`go`), Node.js (`npm`) and Python (`pip`) packages to install in a `cloud` environment.